`runner.setNextParams(...)` can retry a truncated turn in the Java SDK's beta tool runner for the Claude API. Because the call stops the runner from appending the cut-off message, the same conversation prefix is re-sent with a larger `max_tokens` budget. The example doubles the budget up to a ceiling of 8192 and breaks once that is reached. It mutates state only on the `max_tokens` branch, which keeps the loop converging: normal turns auto-append, and the runner exits when no tool calls remain.

```java
long ceiling = 8192;

for (BetaMessage message : runner) {
    if (BetaStopReason.MAX_TOKENS.equals(message.stopReason().orElse(null))) {
        long current = runner.params().maxTokens();
        if (current >= ceiling) {
            break;
        }
        long doubled = Math.min(current * 2, ceiling);
        runner.setNextParams(runner.params().toBuilder()
            .maxTokens(doubled)
            .build());
    }
}
```